The DRAFT BRIEF of the `siege` skill in the math-proof Claude Code plugin tells the judge sub-agent to use `python3` whenever a concrete computation would confirm or kill a step of the proof. It names three examples: checking a candidate identity on examples, verifying a constant, and testing a claimed counterexample numerically. The brief sums the instruction up as "Checking beats believing."